**`attested_device_actor` in Compliance API activity records**

`attested_device_actor` is an actor type in the activity records that the Claude Compliance API returns from `GET /v1/compliance/activities`. The `actor` field of an activity says who or what performed it, and this type denotes an attested mobile device authenticated via Apple App Attest. The object carries two string fields, `external_client_id` and `kid_hash`. It can also include `ip_address` and `user_agent`, both of which are optional and may be null.